Amazon Bedrock, Amazon Bedrock (`bedrock-runtime`) and Claude Platform on AWS are three separate AWS routes to per-message effort, each with a model list of its own: three, six and eight models respectively. Per-message effort is the Messages API beta that changes Claude's effort level for later turns of a conversation. The overlap across all three routes is small, consisting of Claude Fable 5.1 and Claude Opus 5.5. On `bedrock-runtime`, the beta value goes in the request body's `anthropic_beta` array.